**A colleague told me the Webull listing for Claude only advertises market data and makes no claim about security. Is that accurate?**

No, the listing does make a security claim. On its page in the Claude marketplace, the Webull listing says that Webull MCP, the name it uses for the integration, combines real-time data, deep analytics and portfolio visibility with "bank-level account security". It describes the result as "institutional-grade market intelligence" and says the aim is to let users "research, monitor, and act with confidence." These phrases are the listing's own description of the product, so attribute them to the Webull listing if you repeat them to your colleague.